**Redirect URI under the wrong platform**

Registering the redirect URI under the **Web** platform breaks Entra ID sign-in for Claude Desktop on 3P with Microsoft Foundry, because the URI belongs under **Mobile and desktop applications** and has to be moved there. The browser still reaches its confirmation page, so the evidence is in the application logs, where the error recorded afterward is `AADSTS7000218`.